Plugins installed from npm for Claude Code, Anthropic's agentic coding tool, need npm 7 or later since version 2.1.354. That release also set two conditions for a wrapper around the `npm` command. The wrapper has to pass on `NODE_OPTIONS`, and it has to stay in the same folder.